**Comparison: Three Stages of the Lex Product**

Anthropic's case study on Lex, the AI-powered writing platform, shows a product whose focus shifted over time. The table sets the stages side by side.

| Stage | Focus | Examples |
|---|---|---|
| Initial work | The user interface for writers | Addressing pain points like cumbersome track changes |
| With Claude | AI assistance for writers | Comments, document feedback, saved prompts, style and brevity checks |
| Plans at the time of the case study | Refining the user experience | Comparing versions, collaborating with AI, navigating complex writing projects |

The move from the first stage to the second came when the Lex team realized that generative AI could offer instant feedback, idea generation and personalized learning.

Within the second stage, the features differ in scope. AI-powered comments work on highlighted text: a user tags the AI and receives specific feedback or revisions. High-level document feedback works on the whole piece, where Claude points out weak arguments and proposes improvements. Style and brevity checks work on the prose, with suggestions for streamlining text and following style guidelines. Customizable prompts extend across teams or projects, because users can create and share saved prompts to get consistent feedback.

The third stage returns to the interface, where Lex began. Founder Nathan Baschez said that Lex concentrates on improving its application layer, while Anthropic concentrates on developing better models for Lex to use.